**About 150,000 tokens versus about 2,000 tokens**

Roughly 150,000 tokens spent on nothing but tool definitions is the illustrative cost for a Model Context Protocol (MCP) host that loads every tool into the model's context upfront. Roughly 2,000 tokens is the matching figure for a host that discovers tools on demand and brings in only what the current task needs. The second approach is named progressive discovery. The two values come from an example comparison and show the scale of the gap between the approaches.